**Listed `docs.example.com`, now nothing comes back from the main site.** I pasted our docs host into `allowed_domains` for Claude's web search and expected `example.com` pages too. Also, should entries start with `https://`?

Matching runs from parent to child, not the other way. In the Claude API's `allowed_domains` and `blocked_domains` lists, a specific subdomain covers only itself: `docs.example.com` returns results from that subdomain and excludes `example.com` and `api.example.com`. A parent entry includes its subdomains automatically, so `example.com` also covers `docs.example.com`.

As for the scheme, leave it off. Write `example.com`, not `https://example.com`.

```json
{
  "type": "web_search_20250305",
  "name": "web_search",
  "allowed_domains": ["example.com"]
}
```